`WOLFRAM_APP_ID` is the Python variable that holds the Wolfram Alpha App ID in the Claude Cookbook recipe for using the Wolfram Alpha LLM API as a Claude tool (published April 3, 2024). The recipe requires this ID, and a new one can be created for free after signing up. In the published code the variable contains a placeholder, which must be swapped for the real AppID:

```python
# Replace 'YOUR_APP_ID' with your actual Wolfram Alpha AppID
WOLFRAM_APP_ID = "YOUR_APP_ID"
```